**My lead told me to "run the preserved thinking migration" on our Claude integration. I'm new here. Where do I run it, and what do I type?**

Your lead means a subcommand of the `claude-api` skill, which ships with Claude Code and needs no installation. Open the repository that builds your Claude API requests, then enter:

```text
/claude-api preserved-thinking-migration
```

Preserved thinking treats a `thinking` block as valid only while the `system` prompt, `tools`, and earlier messages stay the same. The subcommand locates the code that edits that history and fixes it. Check who pays before you start: the run sends real Messages API requests, billed at the model's normal rates. The skill tells you the cost and waits for your approval first.